The Claude GitHub App is how GitHub is managed in Claude Tag. This sets GitHub apart from the services in Claude Tag's per-service connection guides, such as GitLab, where an admin creates a credential under a dedicated account and pastes it into a connect form. GitHub uses the app in place of a credential, and the instructions for it are on the Configure GitHub access page.